A team building a restaurant booking app has a nightly pipeline that syncs workspace membership in their Anthropic organization. Their workaround is to log in on a laptop and paste the admin token into the pipeline's secrets, where it soon expires.

Automated workloads such as CI should not log in interactively to call the Admin API. They use workload identity federation, in which the job presents a JWT and the SDK or `ant` CLI exchanges it for an access token.

The setup needs a federation rule with `oauth_scope: org:admin`, targeting a service account whose `organization_role` is `admin`. This one rule must be created by a human in the Claude Console, so a teammate does that by hand. The pipeline then points at the rule through federation environment variables such as `ANTHROPIC_FEDERATION_RULE_ID` and constructs its client with no arguments. The SDK or CLI refreshes the token before expiry.